**Who can see something you just made in Claude?**

Only you can. Whether you build it during a chat, start from a template, or produce it in Claude Code, a new piece of work stays with its creator until the creator takes the step of sharing it. This private starting state applies to Claude artifacts on every plan. If you're looking for a way to pass along a home screen widget (beta), there isn't one, because Claude doesn't support sharing those.